Freelance bookkeeper Dana manages three landscaping firms inside a quote-writing product and is signed in to Claude under more than one account. The product's developer worries that she will attach the wrong payer to the wrong firm.

In Linked billing (Claude Platform OAuth, currently in beta), an approval connects a customer's Claude organization to one of the product's user profiles, so two accounts meet and the customer should verify both. The first is the account in the product. The product shows it beside the button, such as "Linking: Greenway Landscapes." The second is the Claude account. The approval page displays it, and the product should ask the customer to check it before approving. The product can't confirm this afterward from the code exchange, because that response doesn't say which organization the customer linked.